The `usage` object in the example response of Get Session Thread (Claude API, Managed Agents beta) collects a thread's active time, token counts, cache figures, list cost and server tool requests. Inside `list_cost`, `amount` is a string and `currency` is a code such as `USD`.

```json
"usage": {
  "active_seconds": 0,
  "cache_creation": {
    "ephemeral_1h_input_tokens": 0,
    "ephemeral_5m_input_tokens": 0
  },
  "cache_read_input_tokens": 0,
  "input_tokens": 0,
  "list_cost": {
    "amount": "2500",
    "currency": "USD"
  },
  "output_tokens": 0,
  "server_tool_use": {
    "web_fetch_requests": 0,
    "web_search_requests": 3
  }
}
```